**Getting the tool name, command or file path inside a hook**

When a Claude Code command hook script needs to know which tool is involved, what command or file path it was given, or what it returned, it gets those values from JSON on standard input. The hook-development skill of the plugin-dev toolkit shows the approach in its advanced reference: store stdin in a variable with `input=$(cat)`, then extract each field with `jq -r`.

```bash
input=$(cat)
tool_name=$(echo "$input" | jq -r '.tool_name')
file_path=$(echo "$input" | jq -r '.tool_input.file_path')
command=$(echo "$input" | jq -r '.tool_result')
```

The Bash command itself comes from `jq -r '.tool_input.command'`.